A generated tool definition containing `"name": "calculate_sum"` may appear in a Java application even though that string occurs nowhere in its code. This happens with the Claude API Java SDK's tool runner (beta), where `BetaRunnableTool.of` receives a class and a lambda and the SDK derives the name itself. It snake-cases the name of the class passed in, so `calculate_sum` traces back to an input class called `CalculateSum`.

```java
static class CalculateSum {
    public double a;
    public double b;
}

BetaRunnableTool calculateSum = BetaRunnableTool.of(
    CalculateSum.class,
    input -> BetaToolResultBlockParam.Content.ofString(
        String.valueOf(input.a + input.b)));
```